Up to 5 projects, web search, voice mode, memory, skills and incognito chats are all available to Claude users without a paid subscription. So are connectors, desktop extensions, user preferences, Artifacts, and file creation and editing with code execution. Five named tools come along too: Claude Whiteboards, Slides, Sheets, Docs and Design. Chat works on Desktop, Android, iOS and the web. Anthropic's pricing page lists this set of features under the Free plan.